**Q: I changed the Dockerfile in the claude-quickstarts `openshell/` demo to `USER root` and now `sandbox create` fails. Does OpenShell simply not allow root?**

Correct. NVIDIA OpenShell refuses to run a workload as root, so an image that declares `USER root` fails at creation with this error:

```
IdentityResolutionFailed: descriptor error: workload identity must not contain UID or GID zero
```

The simplest fix is to keep the line that the demo's Dockerfile ships with:

```dockerfile
USER sandbox
```

Another non-root user also works, on one condition: that user has to own `/workspace`. OpenShell never chowns that directory, so it will not correct the ownership for you.